**`scores.tsv`: rows, columns and cells**

`scores.tsv`, in the `trajectory/` folder of a `/claude-api hillclimb` run on a Claude-powered app, has one row per eval case and one column per round. A cell contains that case's mean score on the primary metric for that round. The grid gives an at-a-glance view across rounds. Both report builders, full and lite, derive it identically from the `results.jsonl` files that hold the raw per-case rows, which is why it can't drift from them.